Every new case in a clinic using Anthropic's legal-clinic plugin starts its communication history at the same point, the intake contact. That contact, which comes from the plugin's `/client-intake` skill, becomes entry number one in the case's log of calls, emails, texts, letters, meetings and voicemails. The rule applies to every new case. It is one of the integrations described by `/client-comms-log`, the append-only client communications skill in the claude-for-legal GitHub repository.